When a law student says "let's do 5 cards on [subject]", "do a session on [subject]" or "run me 10 questions on [subject]", the request is for a practice session on one subject. Within the law-student plugin of Anthropic's claude-for-legal GitHub repository, such requests, along with any wish to drill a fixed number of questions and have the study plan adapt afterward, are the stated use case for the skill named `session`.